**Q: So I added a plugin to our Claude Team marketplace this morning, and half the team says they can't find it. And a Claude Code user says yesterday's update to another plugin never arrived. What's going on?**

For the missing plugin, check two things. Its installation preference in your marketplace settings must not be "Not available," which hides it from members. Cowork and Skills must also both be enabled for your organization, on Team and Enterprise plans alike.

The stale update is probably timing. Changes take effect on each member's next session or plugin refresh, and Claude Code users get them the next time they start Claude Code. If it still doesn't show, check the plugin's version in your marketplace to confirm that the upload succeeded.